A manager at a bike-share company wants a number before approving work to stop the in-house coding agent from paying full price for its conversation history on every turn. The agent runs Claude Opus 5.5, and prompt caching is the feature that fits, since it cuts spend without touching quality.

Anthropic's caching factor supplies the number. It is the token cost with every input token at the input price and output tokens unchanged, divided by the cost as a customer is metered, with a task's first request priced as a cache write. On the 478-problem SWE-bench Pro subset, re-priced from recorded token counts, the factor for Claude Opus 5.5 rose with the effort setting: 2.4 at `low`, 3.3 at the default `medium`, 3.8 at `high`, and 5.4 at `xhigh` (one run). The developer can apply the same division to the agent's own token records.